Rafael edited the pricing spreadsheet on his laptop yesterday, yet the summaries Claude writes for his product launch still quote the old numbers. He had uploaded that spreadsheet to his Claude Code project a week earlier and expected it to stay in sync.

Files uploaded to a project in Claude Code Projects (public beta) are copies. A change made on the computer after the upload does not reach the project, so the threads that Claude starts for each task keep reading the earlier version.

To update it, Rafael opens the project's **Context** tab and uploads the spreadsheet again. When he is asked about the existing name, he chooses **Replace**. He repeats that step each time he changes the file locally and wants the project to have the new version.